**Planning a Go tool for routine organization chores**

An operations manager wants one Go command-line tool that lists roles, adjusts request limits for a team's workspace, checks where monitoring data is sent, and makes a member log in again on every device.

The Anthropic Go SDK added each piece of this organization administration in a known release:

- 1.79.0 (2026-10-07) added `display_name` to RBAC (role-based access control) roles and deprecated `name`, so the tool should read `display_name`.
- 1.81.0 (2026-10-14) added telemetry destinations to the Admin API and a telemetry destination test endpoint.
- 1.83.0 (2026-10-20) added workspace rate-limit updates to the Admin API.
- 2.5.0 (2026-11-02) added GA (generally available) methods for analytics, spend limits and RBAC.
- 2.7.0 (2026-11-05) added support for signing organization members out everywhere.

Version 2.7.0 is the earliest release that includes everything on his list.